Missed connections occur when Claude fails to follow an Agent Skill's references to important files, and they suggest that the links might need to be more explicit or prominent. Unexpected exploration paths occur when Claude reads files in an order the author did not anticipate, which might indicate that the structure is less intuitive than the author thought. On Claude Platform, Skill authors should base each revision on observations like these of how Claude actually uses the Skill, not on assumptions.